Outlook support in Claude's Microsoft 365 connector, for a work or school account, has a read side and a write side. On the read side, Claude searches email threads, searches email in the Archive folder, and finds meeting times. The write side applies only when write actions, which let Claude make changes, are on for the organization. Claude can then send mail, move messages to Deleted Items, and manage drafts, categories, mail filters, and automatic replies. It can also create, update, and delete calendar events and send invitations to attendees.